One line giving the type of financial model, an overall verdict and a count of findings at each severity opens the report on a whole-workbook audit. The verdict is Clean, Minor Issues or Major Issues, and the template reads:

```
Model type: [DCF/LBO/3-stmt/...] — Overall: [Clean / Minor Issues / Major Issues] — [N] critical, [N] warnings, [N] info
```

Claude is told to prepend this line to the findings table for audits at model scope, under the audit-xls skill of the earnings-reviewer agent plugin in Anthropic's GitHub repository anthropics/financial-services.